**Q: How would I start a Docker sandbox per session from async Python, and must it be Docker?**

For self-hosted Claude Managed Agents (beta), run `docker run --rm --detach` as a subprocess and forward five variables, where `work` is the item the SDK poller claimed:

```python
names = (
    "ANTHROPIC_ENVIRONMENT_ID",
    "ANTHROPIC_WORK_ID",
    "ANTHROPIC_SESSION_ID",
    "ANTHROPIC_WORK_SECRET",
    "ANTHROPIC_BASE_URL",
)
env = os.environ | {
    "ANTHROPIC_WORK_ID": work.id,
    "ANTHROPIC_SESSION_ID": work.data.id,
    "ANTHROPIC_WORK_SECRET": work.secret or "",
}
forward = [arg for name in names for arg in ("-e", name)]
launcher = await asyncio.create_subprocess_exec(
    "docker", "run", "--rm", "--detach", *forward, "your-image", env=env
)
await launcher.wait()
```

`ANTHROPIC_BASE_URL` is forwarded only when the host sets it. Your own sandbox launcher can replace `docker run`. Whatever you use, never forward the environment key or your API key, because the agent's commands can read the worker's environment variables.